Defining `WIN32` adds one more method to those that a Zoom Windows SDK meeting listener has to override, beyond the eight `IMeetingServiceEvent` methods required by all versions. "Common Build Errors and Solutions", a guide in the Zoom plugin for Claude, handles it for SDK v6.7.2.26830 by enclosing the declaration between `#if defined(WIN32)` and `#endif`. The extra method is `onAppSignalPanelUpdated`:

```cpp
#if defined(WIN32)
void onAppSignalPanelUpdated(IMeetingAppSignalHandler* pHandler) override;
#endif
```